**My agent in Claude Managed Agents has three MCP servers. What's the way to drop just one of them, and what if I later want none?**

To drop one, send an update (`POST /v1/agents/{id}`) whose `mcp_servers` array holds the two servers you are keeping. The array fields `tools`, `mcp_servers` and `skills` are replaced wholesale, so the list you send becomes the complete list and anything missing from it is removed.

To remove them all, send `[]` or `null`, as either value clears the field:

```http
POST /v1/agents/agent_abc123

{"mcp_servers": []}
```

Omitting a field has a different effect from clearing it. This request doesn't mention `tools` or `skills`, so both keep their stored values.